**Getting `Result: SUPPORTED` on a Linux device**

`Result: SUPPORTED` in a Linux terminal means that the machine is ready to run the virtual machine that Claude Desktop (beta on Linux) uses for tasks. To produce that result, leave out `sudo`, work from the directory where the download was saved, and enter:

```bash
chmod +x cowork-readiness-check && ./cowork-readiness-check
```

The program being run is the Claude Desktop readiness check, which requires neither installation nor sign-in and can be used before Claude Desktop is on the device.